Intercom has shared that it auto-approves 19% of its pull requests (PRs). Its deployment doubled, while downtime from breaking code changes dropped 35%. Anthropic Deputy CISO Jason Clinton cited these figures in his July 21, 2026 article "How Anthropic secures its AI-native software development lifecycle" to show that Anthropic was not the only organization to find value in automated code review.